**Decision guide: where a point belongs in the earnings preview narrative**

The earnings-preview-single skill in the S&P Global plugin (anthropics/financial-services) splits its two narrative pages into parts with separate jobs and length limits. The kind of point decides its place.

*A view on the upcoming earnings release* goes in the executive thesis on page 1. The thesis is capped at 2-3 short paragraphs: 1-2 sentences on what to expect, then 4-6 bullets on the report's EPS (earnings per share) estimate versus consensus, guidance expectations, metrics to watch, what would move the stock and key debates. The skill tells Claude to take a position instead of hedging everything.

*Consensus and estimate data* goes in the Consensus Estimates Table on page 2, the sole guidance/estimates section; it is not to be repeated elsewhere. The columns are Metric, Consensus, Our Estimate and y/y Change. Rows cover Revenue, EPS, Gross Margin, Operating Income and 2-3 company-specific indicators, such as membership revenue, comp sales or eCommerce growth.

*A measure that separates a good quarter from a bad one apart from EPS* goes in "Key Metrics Beyond Headline EPS". That list holds 3-5 items, each naming the metric, the expectation of consensus or management, and its importance.

*A forward-looking issue*, such as something management has to deliver, a possible surprise or a concern of the bears, goes in "Themes to Watch". Allow 3-5 bullets of 1-2 sentences at most.

*A dated event* goes in "Recent News & Developments" if it is material, falls within the last 60 days and could affect the upcoming release or guidance. Each of the 3-5 items is one line: date, headline, brief impact assessment.